At the event-planning agency where Tomás works, venue changes are settled in direct messages, and each planner keeps the guest count in a personal spreadsheet. When someone needs the latest figure, they ask around. The agency now wants AI agents to help with the team's work.

Claude Academy's course "Building Effective Human-Agent Teams" flags this habit as something to examine first. Before bringing agents in, a team should check that what people and agents need is open and searchable rather than sitting in private documents and DMs. The course warns that if most of a team's work lives in private documents and DMs, agents will struggle to stay up to date.

Tomás can list the information that planners and agents will rely on, such as venue decisions and guest counts, and move it somewhere that the team can find and search.